The date on which a HIPAA-ready API organization accepted Anthropic's Business Associate Agreement (BAA) determines whether several Claude Platform features are covered. Versions accepted after 4/1/26 treat five of them as Eligible Services, meaning services that the agreement covers. Those five features of the first-party API are Computer Use, the Compliance API, the Org Management API, the Models API and the Token Counting API.